**Q: Why did Gusto move to auto mode in Claude Code, and what changed in daily work?**

At Gusto, an SMB technology company, the move started as a proactive security upgrade. Martin Emde of the AI Dev Tools team had watched permission fatigue slow the team down. Auto mode replaces per-command approval with a classifier that blocks actions that look potentially harmful. As of Anthropic's August 7, 2026 article, Emde had kicked off 2,425 Claude Code sessions since December, with auto mode as his daily driver. Cross-repo work that used to stall on folder-access approvals now runs uninterrupted. Unattended jobs, such as compiling daily notes from GitHub, Slack and Jira, run on their own.